**Briefing: the Code with Claude session "How we Claude Code"**

"How we Claude Code" is a session listed under Code with Claude on claude.com, at claude.com/code-with-claude/session/ldn-ext-how-we-claude-code. Its subject is Anthropic's own working practice with Claude Code. The listing opens with the invitation, "See how Anthropic engineers actually use Claude Code day to day."

The session is described as hands-on. Participants are told that they will configure a real repo (short for repository) themselves, and that they will do it "the way we do internally," meaning the way it is done inside Anthropic. The listing names four things that make up this configuration:

- project context files
- custom commands
- hooks
- subagents

A comparison follows the setup work. Participants run one task two ways, which the listing calls "stock versus tuned." The tuned run uses the configuration that the participant has just built in the repository, and the stock run goes without it. The task is the same in both cases. According to the listing, the purpose of running it twice is for each participant to "see the difference for yourself."